Under sticky routing, server-side fallback (a beta on the Claude API) can deliver a turn directly to the fallback model. Because no model declined on that turn, the response carries no `fallback` block. The turn is still recognizable as one that the fallback model answered: its `fallback_message` entry identifies it.